# Decision Guide: `status`, `is_error` and `toolset_name` on a Claude `tool_result`

In the Claude Messages API, a `tool_result` content block returns the output of a tool call, linked to that call by `tool_use_id`. Three optional fields describe the outcome and the pairing.

| Situation | What to send |
|---|---|
| The tool finished successfully | `status: "completed"`, or neither outcome field |
| The tool failed | `status: "failed"` or `is_error: true`, one of the two |
| More output will follow | `status: "running"`, if the conditions below hold |
| The call was to a toolset member | Optionally `toolset_name`, in addition |

**Choosing between `status` and `is_error`.** For a failure the two are equivalent, since `failed` means the same as `is_error: true`. They are mutually exclusive within a block and cannot be sent together. With `status` absent, `is_error` decides: true ends the call as `failed`, and anything else ends it as `completed`.

**Deciding whether `running` is available.** Of the three values (`"running"`, `"completed"`, `"failed"`), this is the only one that does not end the call; later `user` messages can add results to it. All of these must be true:

1. The call targets a custom tool that the request itself defines.
2. The model made the call directly, not from code execution.
3. The request declares the `wait_20261101` tool.

When either of the first two is false, finish the call with `completed` or `failed`.

**Filling in `toolset_name`.** A toolset is a family of member tools, such as the browser toolset. On a member's result, `toolset_name` holds the toolset family of the `tool_use` being answered. The string has a minimum length of 1 and a maximum of 64, and it must match `^[a-zA-Z0-9_-]+$`, which allows letters, digits, underscores and hyphens.